**Monday channel readout: an example scheduled task**

Monday channel readout is an example of a scheduled task, a job Claude runs on a regular schedule. It runs every Monday at 8:00 AM with this prompt:

"Compare last week's email, paid, and organic numbers in HubSpot and Amplitude with the week before, using metric-definitions.md in the Marketing folder in Drive. Make slides for the growth meeting, label each number with the report it came from, and say what the data can't explain. Do not post or send anything."

Check the numbers against the reports before presenting them.